**There's a `resources.update` method for Claude Managed Agents sessions. Can I use it to point a mount at a different GitHub URL when the next ticket concerns another repo?**

No, a different repository calls for a new session. In Claude Managed Agents (beta), GitHub repositories stay attached for the entire lifetime of the session that mounted them. On a running session you can list the repository resources and rotate their authorization tokens, and token rotation is what that update call is for. The set of mounted repositories stays as it was at creation.

For the next ticket, create another session and put the repository you want in its `resources` array. GitHub repositories are cached, so a later session that uses a repository you've mounted before starts faster.